An IT administrator named Wen rolled out several connectors and plugins for Claude at a furniture retailer last spring. Now Wen wants to see their activity before planning the next round, and the operations team's scripts are all written in Go.

The Anthropic Go SDK covers the two with separate organization analytics calls. `client.Organization.Analytics.Connectors.List` takes `anthropic.OrganizationAnalyticsConnectorListParams`, sends GET `/v1/organizations/analytics/connectors` and returns pages of `anthropic.AnalyticsConnectorActivity`. `client.Organization.Analytics.Plugins.List` takes `anthropic.OrganizationAnalyticsPluginListParams`, sends GET `/v1/organizations/analytics/plugins` and returns pages of `anthropic.AnalyticsPluginActivity`. In both cases the page is a `*pagination.PageCursor[...]` and arrives with an `error`. Wen's script therefore makes two requests, each with its own params type.

```go
// connectorQuery is an anthropic.OrganizationAnalyticsConnectorListParams
connectors, err := client.Organization.Analytics.Connectors.List(ctx, connectorQuery)

// pluginQuery is an anthropic.OrganizationAnalyticsPluginListParams
plugins, err := client.Organization.Analytics.Plugins.List(ctx, pluginQuery)
```